**We're on Claude Platform on AWS. Do we start with the bucket?**

*I assumed EFS setup is identical everywhere, so I was about to create an S3 bucket first. A sister team on Google Cloud wants to copy my steps.*

The starting point depends on the platform. Enterprise Frontier Safeguards (EFS, beta) has one setup procedure for Claude Platform on AWS and another for Claude Models on Google Cloud (Anthropic managed). In your case, begin with the EFS setup for Claude Platform on AWS, and turn to the customer-owned storage steps for the bucket itself, which is the bucket in your cloud account that receives a workspace's Sealed Safety Data. Your sister team should begin with the EFS setup for Claude Models on Google Cloud (Anthropic managed) instead of copying yours.